Token lifetime and token size are among the request limits of Resumable Messages, a Claude API beta with the header `resumption-2026-10-08`. The token in question is the value that resumes a paused turn. It appears in `stop_details.resumption` when the type is `available`, and a paused stream delivers it in the `message_delta` event:

```sse
event: message_delta
data: {"type": "message_delta", "delta": {"stop_reason": "max_tokens", "stop_sequence": null, "stop_details": {"type": "max_tokens", "resumption": {"type": "available", "token": "Er0BCkYIBxgC..."}}}, "usage": {"output_tokens": 32768}}
```

Code that holds on to this value should be designed around both limits.